When a Claude Managed Agents session uses a self-hosted sandbox (beta), two parties are involved in running it. You operate the infrastructure and the worker process that executes tool calls, and Anthropic runs Claude and stores skills and memory stores. Responsibility for securing such an environment is likewise shared, and Anthropic describes the arrangement as a shared responsibility model.